**`/ship stop` and `/steward stop`**

`/ship stop` and `/steward stop` end a running watch in Claude Code, and the `Stopped watching` line gives the reason `you asked`. A watch is Claude's ongoing work on a pull request, started after `/ship`'s review or by `/steward`. With no watch running, either command produces `Nothing to stop. This session isn't watching a pull request` or `No pull request is being watched in this session`. In that case, scroll up for a `Stopped watching` line.